**`/model` and the prompt cache in Claude Code**

`/model` switches the model in the middle of a Claude Code session, which editing the `model` key in a settings file can't do. The switch has a side effect on prompt caching. Each model has its own prompt cache, so the model you move to can't use the previous model's cache. As a result, the first request after the switch re-reads the whole conversation uncached.